By a single point, a cheaper setup for a legal-citation checker beat its quality bar, and the developer is ready to cross off every pricier alternative.

In a model × effort cost walk on the Claude API, that margin calls for a second run first. The quality floor is the score registered before testing. The noise bar is how far scores move between repeats of one configuration. A cell (model tier plus effort level) that clears the floor by less than the noise bar must run again before it becomes the incumbent whose cost prunes other cells.

One repeat can mislead badly. On a measured frontier-hard eval, a configuration passed one point over the floor at 11 of 20 and later scored 6 of 20 unchanged. A false pass is the expensive error: it can prune the true winner, and the final confirm catches it only after those cells are gone.